For Zoom REST API work on Team Chat messaging, interactive chatbots, Zoom Phone, Zoom Mail or Zoom Calendar, the relevant reference files are grouped under the heading Communication. Work on meetings, user provisioning, webinars and registrants, cloud recording access, usage reports or account management falls under Core APIs instead. Both groupings come from the `build-zoom-rest-api-app` skill, shipped in the partner-built Zoom plugin of the anthropics/knowledge-work-plugins repository.